**Long run titles arrive chopped off. Is my logger broken?**

*Python SDK, Claude Managed Agents beta. I store run and phase names for dynamic workflow runs, and the wordy ones end abruptly.*

Your logger is probably fine. The `workflow_run.created` event holds the name and description of a dynamic workflow run and of each of its phases, and it cuts names to 64 characters. It is still the right event to read for those labels. To inspect what it carries, print it as it comes in:

```python
with client.beta.sessions.events.stream(session.id) as stream:
    for event in stream:
        if event.type == "workflow_run.created":
            print(event.workflow_run_id, event)
```

The event describes the run and its phases only. It doesn't contain the workflow that the agent wrote.